A Claude API service account is a pure identity, consisting of a name plus an organization. It represents a non-human actor within the caller's organization, such as one called `ci-deploy-bot`. Authorization does not live on the service account. It lives on whatever references the account, namely federation rules. The `ServiceAccount` object returned by the Get Service Account endpoint describes this identity.